**Reloads that cut Claude off, and editor panes that lock**

Rafael writes VS Code themes and reloads the window many times a day. A reload used to leave Claude Code mid-step, so he retyped "keep going" each time. He also found himself unlocking the editor group, VS Code's pane of tabs, in which Claude had opened.

The Claude Code VS Code extension addressed both in version 2.1.274 (September 17, 2026). It added continuation of the step that a window reload interrupted, and the chat labels the continuation so Rafael can tell what happened. If he ever prefers that Claude stay stopped after a reload, the setting named Claude Code: Continue After Reload turns the behavior off.

For the locked panes, that release added the `claudeCode.lockEditorGroups` setting. Rafael uses it to stop Claude from locking the editor groups it opens in.